When a tool crashes without producing output, an application may pass along an empty result that is only marked as failed. The Claude Messages API doesn't accept that request. For example, this block has no `content` at all:

```json
{
  "type": "tool_result",
  "tool_use_id": "<id of the tool_use block>",
  "status": "failed"
}
```

The same rejection applies to a block with `is_error: true`, and to one whose `content` is present but empty. Add text that names the failure. Although the block above uses `status`, the 400 message mentions the other field: ``content cannot be empty if `is_error` is true``.